**The `CLAUDE-SECURITY-<timestamp>/` results directory**

`CLAUDE-SECURITY-<timestamp>/` is where the Claude Security plugin puts the results of a scan run in your Claude Code session. The directory name carries a timestamp, and the directory sits in the folder where you started Claude Code. Two of its files hold the findings:

* `CLAUDE-SECURITY-RESULTS.md` is the report. For every finding it gives an ID such as `F1`, the impact, an exploit scenario, severity, confidence, and a recommendation.
* `CLAUDE-SECURITY-RESULTS.jsonl` is a machine-readable version, with one JSON object on each line.